**Can Claude Code use my terminal's real cursor? The block in the prompt ignores my blink settings.**

Set `CLAUDE_CODE_NATIVE_CURSOR` to `1`. Claude Code then shows the terminal's own cursor at the input caret in place of a drawn block, and that cursor respects your terminal's blink, shape and focus settings. To keep it across launches, put it in `~/.claude/settings.json`:

```json
{
  "env": {
    "CLAUDE_CODE_NATIVE_CURSOR": "1"
  }
}
```

The value `0` is not an off switch. Claude Code reads `0` exactly as it reads an unset variable, so in a session where the terminal's own cursor is already on, setting `0` won't bring the drawn block back.